The "Claude Code" workspace is created automatically in a Claude Console organization. Its creation is triggered the first time a member signs in and Claude Code creates an API key for them. The workspace exists exclusively for Claude Code authentication and usage, so you can't create API keys for it yourself.